# Hidden credential folders in Claude Code's Bash sandbox

Bash sandboxing in Claude Code restricts the shell commands that Claude runs, and one of its defaults is to hide saved credentials from them. Several failures that look unrelated come from this behavior.

The most common one is a false report of being logged out. Tools such as `aws`, `gcloud`, `az`, and `vault` can claim that credentials are missing while the user is logged in, because the saved credentials are invisible inside the sandbox. A second login doesn't help. On macOS, the same cause can produce the message `gcloud failed to load`.

SSH keys are affected too. Claude Code v2.1.341 and later hide most of the `~/.ssh` folder by default. For Git over SSH, the key file and any `~/.ssh/config` file go in `sandbox.filesystem.allowRead` in `~/.claude/settings.json`, followed by a look at the `sandbox.credentials` and `sandbox.filesystem.denyRead` entries to confirm that the key is readable. Commits signed with an SSH key file fail with `No private key found` until the private key file is on the `allowRead` list. In both cases the entry exposes the key to every sandboxed command, not just to Git.

Two further effects apply on Linux and WSL2. The first concerns writes: a file that a sandboxed command saves into a hidden folder can be thrown away without any error. For that reason, login commands belong outside the sandbox. The second concerns repositories that track files inside a hidden folder. Sandboxed `git` lists those files as deleted, and `git commit -a` can commit the deletion.